Blanket access limited to stable features is available to an Anthropic RBAC Role as a single `organization` grant. According to the `anthropic_rbac_role_permissions` page of the public-beta Anthropic Terraform provider, its coverage is the stable-feature portion of what `capability_access_all` grants, and that portion is taken as it stands when the permission is checked. It carries no model-access entitlements. The `action` value for this mode is `capability_access_all_ga`.